URL sources and the Files API are two input sources that Claude in Amazon Bedrock leaves out on its `bedrock-mantle` endpoint. The restriction on URL sources covers both images and documents. A Messages API request sent to `bedrock-mantle` therefore cannot supply an image or a document by web address, and it cannot draw its input from the Files API.